`ant auth status` confirms the result of dropping an API key from code that uses the Claude SDK or the `ant` CLI. It is the second of two steps. The first is to unset `ANTHROPIC_API_KEY` everywhere the code runs, because the SDK and the CLI keep using the variable while it is set. Then run the check, which shows the credential the CLI now uses:

```bash
ant auth status
```